**Sample proposal: measurement options for sign-off**

*An illustrative note from an engineer to the owner of a Claude-powered support app, sent before hill-climbing (round-by-round improvement against a fixed pass/fail eval) begins.*

I need your choice on two settings that decide how far the score can be trusted: the number of held-out test cases, n, and reps, the number of times each prompt runs. For a binary pass rate the 95% confidence interval has a half-width near `1/sqrt(n·reps)`.

| Option | Test cases | Reps | Approximate 95% CI |
|---|---|---|---|
| A | 25 | 2 | ±14 points |
| B (recommended) | 50 | 2 | ±10 points |

Under option A, a movement of a few points on test sits well inside the interval. Option B is tighter, though small changes still fall within its range. Adding reps would narrow either option further, because test size and reps act on the same quantity. The rep count is yours to pick, and I have not defaulted it silently.

Two bookkeeping commitments follow from your choice:

1. **Per-case results.** Both options repeat each prompt, so a case is reported as "k of N reps passed", for instance "1 of 2 reps passed". A single verdict would hide that mixed outcome.
2. **Case IDs.** The split goes into `_state.json` using the `prompt_id` values exactly as `baseline/results.jsonl` shows them. A runner that sanitizes ids for file paths stores its rows under the sanitized form, so I will copy from the results file.